# Briefing for Operations Leads: The Runbook Skill

**What it is.** Anthropic's GitHub repository anthropics/knowledge-work-plugins contains an Operations plugin, and one of its skills lives at `operations/skills/runbook/SKILL.md`. The skill's job is to create or update an operational runbook, a step-by-step procedure for a recurring task. The plugin's README gives these installation commands:

```bash
claude plugin marketplace add anthropics/knowledge-work-plugins
claude plugin install operations@knowledge-work-plugins
```

**What a knowledge base adds.** When a knowledge base connector is connected (the skill refers to it with the placeholder `~~knowledge base`), Claude is told to look for existing runbooks and update one rather than start from scratch. Claude is also told to publish the finished runbook to the ops wiki.

**What an ITSM tool adds.** ITSM stands for IT service management, and the skill's placeholder for such a tool is `~~ITSM`. With that connector in place, the skill directs Claude to tie the runbook to related incident types and change requests. It also directs Claude to fill in escalation contacts automatically from on-call schedules.

**What the team still does.** The skill's advice on testing needs a person. Someone who is unfamiliar with the process should follow the runbook as written, and the places where that person gets stuck should then be fixed.

**Without connectors.** The README states that the plugin's commands also work standalone, using the context and details that the user provides, so neither connector is required to produce a runbook.